# Post-Incident Review: A Test Script Removed a Production Custom Skill

**Summary.** In this example incident, a team on the Claude API lost a custom Agent Skill (an uploaded folder of instructions and scripts for Claude) when a cleanup script written for test Skills deleted it. Deleting a Skill also removes all of its versions.

**Cause.** The production Skill and the test Skills had all been uploaded to the Default Workspace. The team assumed that a Skill belonged to whoever uploaded it. In fact a custom Skill belongs to the whole workspace, with no scoping to an end user, a conversation or a session. Every API key that can access the workspace can read, use and delete each custom Skill in it, so the script's key had full power over the production Skill.

**Contributing factor.** The Default Workspace is broadly reachable. All service accounts, and all users whose organization role permits API access, can use it on top of any workspace they have been added to.

**Corrective actions.**

1. Upload the production Skill to a workspace of its own, and access it only with keys scoped to that workspace.
2. Before any cleanup, print what the key can reach. In the Python SDK, `client.skills.list()` returns both Anthropic pre-built and custom Skills, and `source="custom"` narrows the result to uploaded ones.
3. Inspect a candidate with `client.skills.retrieve()` before removing it.

```python
client = anthropic.Anthropic()

for skill in client.skills.list(source="custom"):
    print(skill.id, skill.display_name, skill.source.type)

candidate = client.skills.retrieve(skill_id="skill_01AbCdEfGhIjKlMnOpQrStUv")
print(candidate.display_name, candidate.latest_version_id, candidate.created_at)
```

The retrieve call covers a single Skill and shows its display name, the ID of its newest version and its creation time, which gives a reviewer something to confirm first.